An engineering-enablement team wants a leaderboard of Claude sessions per developer. The person building it narrows one session list to a few teammates without trouble, then looks for the same option on the other list and finds none.

The Compliance API has two session lists with different filters. The remote session list supports `organization_ids[]`, which takes an organization's `uuid` or its `org_`-prefixed form. It also supports `user_ids[]`, which takes the `user_...` IDs returned by List organization users. The local session list has neither an organization filter nor a user filter.

Local sessions are attributed after retrieval instead. Each session object has a `user.id`, so the leaderboard code fetches the local session list, groups the objects by that value, and looks up display names in the `full_name` field of List organization users, which needs the `read:compliance_user_data` scope.